**I'm relaying Claude's streamed output to a live UI from Ruby. If the data stops flowing midway, I'd like to fail after 30 seconds of silence. Which setting does that?**

Use `stream_idle_timeout`. In the Anthropic Ruby SDK it controls how long a stream that has already started may go without data before it fails, and the default is 5 minutes. The value is in seconds, or `nil` for no limit. It can go on the client or in `request_options`.

```ruby
anthropic = Anthropic::Client.new(stream_idle_timeout: 30)

stream = anthropic.messages.stream(
  max_tokens: 1024,
  messages: [{role: "user", content: "Hello, Claude"}],
  model: Anthropic::Model::CLAUDE_OPUS_5_6
)

stream.text.each { |text| print(text) }
```

The separate `timeout` option isn't about silence: once set, it ends any stream that runs longer than its value.